**I thought the Remote connector for Claude only had a tool for the payroll calendar and nothing for payslips. True?**

No, payslips are covered as well. Remote MCP, the connector that Remote lists in the Claude marketplace for its global employment infrastructure, has four payroll tools:

- `get_payroll_calendar`
- `list_employee_payslip_files`
- `get_payslip_breakdown`
- `list_employee_payroll_outputs`

The calendar tool is the first of these. Two others have payslips in their names, `list_employee_payslip_files` for the files and `get_payslip_breakdown` for a breakdown, and the fourth is named for an employee's payroll outputs. Payroll is one of the areas that the listing says Remote operates.